Millions of enterprise users were the audience Anthropic said it reached through Microsoft's productivity platform in September 2025. The event behind that claim was Microsoft's announcement, dated September 24, 2025, that Anthropic's Claude models could now be used inside Microsoft 365 Copilot. The description of the audience's size is Anthropic's, while the availability itself was announced by Microsoft.